An intern at a nonprofit wrote a script that emails each Claude project's creator a weekly activity note. It crashes on certain rows when it tries to read the address.

The script calls the Claude API's beta Get Chat Project Usage endpoint, `GET /v1/organizations/analytics/apps/chat/projects` (Claude Enterprise plan, `read:analytics` scope), where `created_by` is not always filled. Normally it is a user object, shown below, with `type: "user"`, a tagged `id` such as `user_...`, and `email_address`. It is null if the project was deleted before attribution was recorded, and also if the creator's account no longer exists. The companion field `created_at`, an RFC 3339 timestamp, is null in the deleted-before-attribution case. The script should check `created_by` for null before reading `email_address` and skip those rows.

```json
"created_by": {"id": "id", "email_address": "email_address", "type": "user"}
```